**Lab handout: plan a first run with staged input data**

*Goal:* create one Claude Managed Agents session (beta, header `managed-agents-2026-04-01`) on the Claude API, and have its input file waiting in a self-hosted sandbox. The lab assumes a sandbox-per-session setup that uses a spawn script or the SDK poller to launch sandboxes.

**Part A: pick a way to authenticate the creation request.**

Either option works, because the Claude API accepts more than one kind of credential.

- *API key.* No federation access token is needed to create the session.
- *Federation access token.* With Workload Identity Federation already set up, your workload hands over its identity token in exchange for an access token. A cURL request can take that token from the environment variable `ANTHROPIC_AUTH_TOKEN`. Confine the variable to the shell that runs cURL, since it has precedence over the federation settings.

Write down which option you chose and, for the second, which shell holds the variable.

**Part B: get the file into the sandbox.**

"Staging" means placing session-specific files in the sandbox yourself. Anthropic doesn't mount them into self-hosted sandboxes. Carry out these steps in sequence:

1. When creating the session, add a file reference, such as an S3 path or a commit SHA, to `metadata`.
2. In the spawn script or `--on-work` handler, retrieve the session with `GET /v1/sessions/{session_id}` and read `metadata`.
3. Stage the referenced files into the working directory before any tool runs.

**Check your plan.** Step 2 has nothing to read unless step 1 happened, and step 3 has no location to fetch from unless step 2 happened.